Four kinds of spreadsheet work call for four approaches. To see both the formulas and the values of a model, Claude is told to call `load_workbook` twice. To glance at contents, it runs `markitdown file.xlsx`. To load or export large amounts of data, it relies on the `pandas` functions `read_excel` and `to_excel`. To build or change cells that carry formulas and formatting, it uses `openpyxl`. This division of labor comes from the task table at the top of the xlsx skill in Anthropic's anthropics/skills repository.